**Q: New to estimating here. Our customers send quote requests in every format you can imagine. I figure I have to retype them into a clean template before Claude for Manufacturing can read them, right?**

A: No. The customer-inquiry-intake skill in the Claude for Manufacturing plugin reads a customer RFQ (request for quotation) in whatever shape it arrived. The plugin's listing gives these examples: a PDF drawing package, a 40-line spreadsheet, a portal export, a phone photo of a marked-up print, or a forwarded thread. If one customer exports a request from a portal and another photographs a print with a phone, the skill reads both as they came in.